Logs from an escape-room hint generator show a 403 on each call to Claude. The developer is puzzled, because he already gave the service's role permission to run inference on the workspace. Reading the response more closely, he sees the type `permission_error` and the action `sts:TagGetWebIdentityToken`.

On Claude Platform on AWS, inference permission alone isn't enough, since callers also need two AWS Security Token Service (STS) actions. When a 403 `permission_error` names either `sts:GetWebIdentityToken` or `sts:TagGetWebIdentityToken`, the fix is to grant both of them, even though the message may mention only one. The grant goes to the IAM principal that the error message names, so he reads that identity from the message and adds both actions to its policy alongside `aws-external-anthropic:CreateInference`. The requirement is the same for SigV4-signed requests and for API key requests.